After asking for quoted evidence, a library's developer noticed that the chat window showed only "Yes. " and dropped the rest. His code displayed the first piece of the response and ignored everything else.

With citations enabled, the Claude API returns Claude's answer split into several text blocks, each carrying part of the text. A block that draws on the document also has a `citations` list, and the other blocks have none. In Python, an answer looks like this:

```python
[
    {"type": "text", "text": "Yes. "},
    {
        "type": "text",
        "text": "You can borrow ten books at a time",
        "citations": [
            {
                "type": "char_location",
                "cited_text": "Members may borrow ten books at once. ",
                "document_index": 0,
                "document_title": "Borrowing rules",
                "start_char_index": 60,
                "end_char_index": 98,
            }
        ],
    },
    {"type": "text", "text": "."},
]
```

His app should display the text of every block in order and show quotes only for blocks that carry a `citations` list.